**Labeling and describing a Managed Agents environment**

A team with several environments in the Claude Managed Agents beta can tell them apart in three ways at creation. Every environment must have a `name` string. Free text about its purpose can go in the optional `description` string, and key-value pairs like `{"key": "value"}` go in `metadata`. The fourth top-level field, `config`, carries the technical setup. These four make up the CreateEnvironment body, sent in Go with `client.Beta.Environments.New`.